**Handling pipelines, failed builds and test suites without a terminal**

A developer who wants to manage CI/CD pipelines, work out why a build failed, or optimize a test suite can do so from inside Claude instead of opening a terminal. The Claude marketplace entry that offers these three capabilities is the CircleCI connector. Its page is claude.com/marketplace/plugins/circleci, which carries an "Add to Claude" link.